Initiation reports require a full XLS model, but earnings updates do not: for an update, the Word (DOCX) report is the main product and the spreadsheet can be skipped. The step that touches the spreadsheet applies if a complete model was already built for the company at initiation. In that case it receives the actual figures for the reported quarter, new estimates for upcoming quarters and a refreshed valuation. This rule is Step 14 of the earnings-analysis skill's workflow in anthropics/financial-services.